**Worked example: a payment reminder to a reliable customer**

Anthropic's Small Business plugin, kept in the GitHub repository anthropics/knowledge-work-plugins, contains a skill called invoice-chase. One of that skill's reference files, titled "Gentle Reminder — Good Customer Example," walks through a single made-up case. Acme Corp owes USD 1,200 on an invoice that is 18 days past due, and it paid on time in 5 of 5 prior invoices. The file scores this customer `good-payer` and assigns the tone Gentle.

The sample email for this case reads:

> **Subject:** Quick reminder: Invoice #1042 for USD 1,200
>
> Hi Sarah,
>
> Just a quick note — Invoice #1042 for USD 1,200 was due on April 9 and I haven't seen payment come through yet.
>
> I know things get busy — if it's already on its way, please disregard! If not, here's the link to pay online: [Pay Invoice #1042 — USD 1,200]
>
> Thanks so much, and let me know if anything looks off on the invoice.
>
> [Owner name]

The subject line names the invoice and the sum owed. In the body, the first sentence supplies the invoice number, the amount and the due date, then observes that no payment has arrived. A link for paying online follows, and the message ends by thanking the customer and inviting her to flag any problem with the invoice.

Among the reasons the file gives for why the email works, two concern how the lateness is framed. The message starts from the assumption that the missed payment was an oversight, and it accuses no one. It also hands the customer an easy out: if the money is already on its way, she can ignore the note.